Obtaining a Google access token is only part of calling Claude Models on Google Cloud (Anthropic managed). Google Cloud IAM controls access to this Anthropic-operated API, so the calling identity also needs permission on the project. For example, an application running on Google Cloud calls with its attached service account, which is therefore the identity to authorize. The role to grant it on the project is `roles/claude.user`.